A discovery biologist has found a protein that looks promising in his disease model. Before he proposes a program around it, he wants to know who else has gone after it, how far they got, and what went wrong for patients along the way.

This work is called target diligence, and the DrugBank plugin for Claude supports it. Drawing on DrugBank's Biopharma OS, it lets him see every drug that hits a given target, along with each drug's action type and its phase. It also shows safety liabilities such as adverse effects and interactions.

He connects the plugin with an active Biopharma OS account, names his target in Claude, and asks which drugs act on it, how they act, what phase each is in, and which adverse effects and interactions are recorded. Querying through the plugin is read-only.